**When a skill wants to read from another MCP server**

A skill loaded from one MCP server normally has its resource reads sent back to that same server. Reaching a second server is possible only with explicit approval, given call by call, in which the two servers are both named. To enforce this, a host marks loaded content with its origin. The MCP Skills extension requires the binding to use a label that the host assigns.